# Review of a cutover plan for Enterprise Frontier Safeguards

A team on Claude Models on Google Cloud (Anthropic managed) is turning on Enterprise Frontier Safeguards (EFS), a beta feature enabled per workspace. Their organization has a Legacy Zero Data Retention (ZDR) arrangement, and they submitted this plan:

> 1. Create the new workspace with the **Enterprise Frontier Safeguards** card and our bucket selected.
> 2. Replay a sample of real production prompts to it right away. Legacy ZDR means nothing is stored at Anthropic.
> 3. Use the new workspace's ID in the test script only. The application config stays as it is.

**Comment on the reasoning in step 2.** Legacy ZDR doesn't give that assurance here. The bucket selection needs time to take effect, and until it does, Sealed Safety Data (data that EFS otherwise writes to your selected bucket) might land in Anthropic-managed storage. That holds even for an organization with Legacy ZDR.

**Comment on the content in step 2.** Replace the production sample with purpose-written tests. Before the selection takes effect, send the workspace test requests only, and leave sensitive data out of them.

**Comment on step 3.** The test script is right to carry the new workspace's ID, but the plan stops too early. Every later request that EFS should cover needs that ID as well, so the application must switch to it at cutover.

**Missing step.** Add the wait before cutover. The application stays on its existing workspace until 10 minutes after the first new object arrives under `safeguards-data/slab/` in the organization's folder of the bucket.